A revoked secret should stop going out through the self-hosted Agent Proxy for Claude Code. If that secret reaches the proxy as a file copied from a secret manager the proxy can't read itself, the file has to be removed once a fetch shows the secret deleted or disabled, or fails in any other way that isn't temporary. Only a "try again later" failure, such as a timeout, leaves the previous file where it is. Making this choice on each failed fetch is a requirement of the root script that writes the files.